**I assumed our Ruby app could keep `Anthropic::VertexClient` on the Anthropic managed offering since it's still Google Cloud. Same for our C# and PHP code?**

All three need a different client. The Vertex-named classes create clients for Claude Models on Google Cloud (Google managed), and Claude Models on Google Cloud (Anthropic managed) has its own:

- **Ruby:** `Anthropic::VertexClient` gives way to `Anthropic::GoogleCloudClient`.
- **C#:** `AnthropicVertexClient` gives way to `AnthropicGoogleCloudClient`.
- **PHP:** `Anthropic\Vertex\Client` gives way to `Anthropic\GoogleCloud\Client`.

In each language, install the SDK package that provides the Anthropic managed client, then change the code that imports and creates your client. The project and workspace ID should already be set as environment variables by that point in the migration.